The `/goal` command in Claude Code manages a completion condition that Claude works toward across turns, and its argument determines what it does. A condition sets the goal, no argument checks its status, and `clear` removes it. A session can have only one active goal, so setting another replaces the current one.

```text
/goal all tests in test/auth pass and the lint step is clean
/goal
/goal clear
```